**Q: I'm new to this. We use Claude Models on Google Cloud, the Google managed one. What do I add to my Java project, and which environment variables does it look at?**

Add `com.anthropic:anthropic-java-vertex` alongside `anthropic-java`, at a matching version. It gives the Anthropic Java SDK a `VertexBackend`, the class that connects the client to the Google managed offering. You can create it with `VertexBackend.builder()` or with `VertexBackend.fromEnv()`. The `fromEnv()` route reads two variables, `CLOUD_ML_REGION` and `ANTHROPIC_VERTEX_PROJECT_ID`, and uses Application Default Credentials.

```java
AnthropicClient client = AnthropicOkHttpClient.builder()
    .backend(VertexBackend.fromEnv())
    .build();
```

Check which offering you have before choosing. The Anthropic managed version of Claude Models on Google Cloud uses a different class, `GoogleCloudBackend`, from a different artifact.